Farmers, dealers and outside programmers all write to a company that makes soil moisture sensors. Every message goes to the engineers, who answer "Is there a workshop on the dashboard?" between debugging dead probes. The developer wants Claude to divide the load.

Ticket routing with the Claude API starts from a well-defined list of user intent categories, meaning labels for what the sender wants. Three example categories suit technical and learning tickets:

* **Technical issue:** hardware problem, software bug, compatibility issue, performance problem.
* **Integration and API:** integration assistance, API usage questions, third-party compatibility inquiries.
* **Training and education:** product training requests, documentation inquiries, webinar or workshop information.

A probe that stopped reporting is a hardware problem under technical issue. A programmer connecting the readings to irrigation software needs integration assistance. The workshop question goes to training and education, away from the engineers' queue.